# Support thread: "I copied our old beta headers and now the request fails"

**Developer:** I switched our Claude Messages API integration to `computer_toolset_20260801`. We still send every `anthropic-beta` value we used before: `computer-use-2025-11-24`, `fine-grained-tool-streaming-2025-05-14` and `mcp-client-2025-11-20`. The response is an `invalid_request_error`.

**Support:** Start with `fine-grained-tool-streaming-2025-05-14`. The API rejects that header when the request has a client toolset, meaning a computer use or browser use entry that declares a fixed set of member tools. Remove it. You can still stream, and each member's `input` will arrive as one complete `input_json_delta`.

**Developer:** What about the computer use header?

**Support:** `computer_toolset_20260801` is the stable successor to the beta versions and needs none. `computer-use-2025-11-24` belongs to `computer_20251124`, and `computer-use-2025-01-24` belongs to `computer_20250124`. Those earlier versions are available on the models listed for them.

**Developer:** Can I drop the MCP one too?

**Support:** Not while you use the MCP connector. Its `type` is just `mcp_toolset`, with no date, so the header carries the version. Send one that your platform accepts: `mcp-client-2026-11-21`, `mcp-client-2026-09-15` or `mcp-client-2025-11-20`. Apart from the MCP connector and the two earlier computer use versions, the only Anthropic-provided tool that needs a header is the advisor, `advisor_20260301`, with `advisor-tool-2026-03-01`.

**Developer:** We may move this workload to Claude Managed Agents.

**Support:** Client toolsets are Messages API tools. Neither the computer toolset nor `browser_toolset_20260801`, the first version of the browser use tool, is currently available as an agent tool in Managed Agents. That product provides its own built-in agent toolset, MCP toolsets and custom tools.